**How do I decline Claude Code's LSP plugin recommendation without killing it everywhere?**

*I don't want the Lua plugin, but I'd still like suggestions for other languages. I figured hitting Esc would make it go away for good?*

Esc is only temporary. In Claude Code's **LSP plugin recommendation** dialog, which offers to install a language server plugin, pressing **Esc** is the same as choosing **Not now**: the dialog closes, and a later session can offer the plugin again. The three ways to decline differ in reach:

* **Not now** or **Esc**: closes the dialog, and the offer may return.
* **Never for this plugin**: ends the dialog for that one plugin.
* **Disable all LSP recommendations**: ends it for every language.

For your Lua case, pick **Never for this plugin**.